**Q: I freelance as a ghostwriter. How many clients have solo operators or small agencies handled with Pressmaster?**

According to Anthropic's Pressmaster case study, independent operators managed 15 to 25 clients each through the platform, which uses Claude to generate thought leadership content. They did it by sending interview prompts, collecting insights, and letting the system handle generation and repurposing. The case study says this opened a category of work that previously wasn't economically viable. Small teams of three handled as many as 50 clients. It also identifies agencies and freelancers as the group for whom the change in scale was most visible.